**A pin set through the Plugins API**

A pin holds a plugin on a chosen served version, the version members receive. In the Claude Enterprise Plugins API, each successful `POST /v1/organizations/plugins/{plugin_id}` sets the pin through the API. From then on, saves in claude.ai do not change the served version. That lasts until someone chooses a version in claude.ai or a publish into the plugin goes through. Neither event removes the pin: the plugin stays pinned either way.